**Q: Our system prompt dates from an older model that narrated constantly, so it includes "hold all findings for the final response." Claude Fable 5.1 is now too quiet. Can I just append "give more updates" at the bottom?**

Delete the old line before you add anything. Some earlier models gave frequent updates while working, and instructions like yours were written to rein that in. Claude Fable 5.1 already writes fewer user-facing updates during long tool-calling turns than Claude Fable 5, and such lines suppress its narration. Audit the whole prompt for similar instructions and remove them. If the agent is still quieter than you want afterward, add a short system prompt line stating when you want user-facing text and what each update should contain.